The `anthropic` Python SDK must be version 0.71.0 or later for the Claude Cookbook tutorial "Introduction to Claude Skills," published October 14, 2025. If the installed version is too old, upgrade it with pip:

```bash
pip install anthropic>=0.71.0
```

Installing is only half of the fix. Restart the Jupyter kernel afterward so that the notebook picks up the new version of the SDK.